**Our `ant` CLI is at 1.32. Does the worker version matter, given that Anthropic handles the memory files?**

We run Claude Managed Agents sessions in a self-hosted environment and want to add memory stores.

**Answer:** It matters, because Anthropic's infrastructure materializes memory stores only for cloud environments. In a self-hosted environment that job belongs to your own worker: it downloads each store into the sandbox and syncs the agent's changes back to the store. So you need a worker that can mount memory stores, and there are two kinds:

- The `ant` CLI at version 1.33.0 or later, which means your 1.32 install needs an upgrade.
- `EnvironmentWorker` from the Python, TypeScript, or Go SDK.

Memory stores in self-hosted sandboxes are a beta feature of the Claude API.